When a new colleague starts, a good onboarding guide gives them instructions and reference materials in an organized form. Claude can receive the equivalent, with executable code included, because it runs in a virtual machine that has access to a filesystem. Each such collection is stored as a directory and provides capabilities beyond the reach of prompts alone. These directories are Agent Skills.